Anthropic's `k12-lesson-differentiation` skill carries a revision into the finished documents in the way the current output path's file says. After `differentiation.json`, the baseline for the set, has been edited, the handling differs by format. For Docs and canvas, Claude updates only the parts and pages whose content changed. For Word, the documents are re-rendered.